**`cacheScope: "private"` in an MCP `prompts/list` result**

`cacheScope: "private"` restricts the caching of a `prompts/list` result in the Model Context Protocol (MCP) specification, version 2026-07-28. The response MAY still be cached and reused, but only within the same authorization context. Caches MUST NOT be shared across authorization contexts. For example, a request made with a different access token requires a different cache.

```json
"cacheScope": "private"
```